# Worked example: turning off the Bash tool with a Claude Code mod

A team wants Claude to use the file tools in its project rather than the Bash tool. A Claude Code mod can do this with one hook, a handler registered through `on`, on the `tool.call` event.

The hook should fire for Bash only, so it gets a matcher. This is a filter object passed as the second argument to `on`, and the hook runs only when each of its fields matches the corresponding field of the event.

```javascript
on('tool.call', { tool: 'Bash' }, async () => {
  return { deny: 'Bash is turned off in this project. Use the file tools.' }
})
```

Suppose Claude calls Bash. The matcher's `tool` field equals the event's, so the handler runs. It never calls `next`, the function that would pass the event onward, so the command doesn't execute and Claude reads the `deny` text. A Read call doesn't match, and the handler isn't invoked for it.

This hook covers the Bash tool only. Claude can also run shell commands with the Monitor tool, so blocking shell commands means listing both tools, plus `'PowerShell'` if anyone runs the mod on Windows or with the PowerShell tool turned on.

Matcher fields come in three forms:

| Matcher | Form | Matches |
|---|---|---|
| `{ tool: 'Bash' }` | Value | Bash calls only |
| `{ tool: ['Edit', 'Write'] }` | Array of allowed values | Edit calls and Write calls |
| `{ tool: /^mcp__github__/ }` | Regular expression | Every tool named with the prefix `mcp__github__`, which is every tool of one MCP server |